**A weather lookup for a hiking planner**

Someone building a hiking planner wants Claude to fetch current conditions. A place must always be supplied, while the temperature scale can be omitted. When a scale is given, only two spellings work with his backend.

A user-defined tool in the Claude API expresses these rules through `input_schema`, the JSON Schema object describing its parameters. He adds this definition to the request's top-level `tools` parameter:

```json
{
  "name": "get_weather",
  "description": "Get the current weather in a given location",
  "input_schema": {
    "type": "object",
    "properties": {
      "location": {
        "type": "string",
        "description": "The city and state, e.g. San Francisco, CA"
      },
      "unit": {
        "type": "string",
        "enum": ["celsius", "fahrenheit"],
        "description": "The unit of temperature, either 'celsius' or 'fahrenheit'"
      }
    },
    "required": ["location"]
  }
}
```

Listing `location` under `required` makes that string mandatory. `unit` is absent from the list, so it stays optional, and its `enum` limits the value to `celsius` or `fahrenheit`.